Who decides what runs next is the question that separates Claude Code's four ways of running a multi-step task. When a script makes that decision, the feature is a dynamic workflow, available on all paid plans (via `/config` on Pro), the Anthropic API, Amazon Bedrock, Google Cloud's Agent Platform and Microsoft Foundry. When a lead agent chooses turn by turn for its peer sessions, it is an agent team. Claude choosing turn by turn which workers to spawn describes subagents, and Claude following the prompt describes skills.